MCP servers behind a Claude Enterprise MCP tunnel must require OAuth, so the member who tests the tunnel signs in before making any tool call. Adding the connector is the Owner's job, and signing in is the member's. The place to do it is the member's own connector settings in claude.ai, where they look up the connector that points at the tunnel and click **Connect**.